**Doesn't `bill_to: "self"` override whichever credential I use?**

*My understanding: the token only authenticates, and `billing_policy` alone decides who pays. So I can switch the payer per request without switching credentials.*

That breaks down with a customer's access token. In Claude Platform's linked billing beta, a request made with a customer's token can't be billed to you. Setting `bill_to: "self"` on it makes the Claude API return a `400 invalid_request_error` with no error code. Requests that you pay for have to be sent as your operator service account, meaning the service account that operates your OAuth app, so your client must pick the credential along with the payer. If Anthropic has limited your organization to billing customers, you can't pay for requests yourself under any credential.